**Avoiding a tool that runs twice**

A tool can run twice when a self-hosted Claude Managed Agents deployment resends a request to an MCP server after the tool already began. In the workload authorization grant flow, the server's owner avoids this by reserving authorization statuses for failures found beforehand: `403` when a scope is missing, and `401` when the token is absent or invalid. Any failure that comes after the tool starts is returned as a tool error.